**Frankfurt by habit, or a US region?**

By default, the infrastructure templates of a ski-resort booking assistant create everything in Frankfurt. Its developer is about to add an encryption key that will protect the data Anthropic stores, and pauses over the region field.

With customer-managed encryption keys (CMEK) on Claude Platform and Claude Enterprise, Anthropic processes all encryption operations in US regions. A key outside the US is allowed, at some cost in latency. The cost matters because every wrap or unwrap of a data key (a key Anthropic uses to encrypt stored data) is a round trip to the customer's key management service (KMS). If response time is the priority, the developer should open the CMEK setup page for the chosen service, AWS KMS, Google Cloud KMS, or Azure Key Vault. Each one names the lowest-latency regions.